Suppose a Claude API agent must investigate four questions that don't depend on one another. Handled in sequence, their durations add up. Sent at the same time as four requests, each working in a context of its own and reporting back just what it found, they hold up the task only until the longest one completes. Requests used in this way are called subagents.